Nadia is building a lobby display for a coworking space that shows whether the members' weekly call is live and how many people are in it. She needs a small summary to read. In the Zoom plugin's meeting dashboard example (anthropics/knowledge-work-plugins), `GET /api/meetings/:meetingId/status` provides it. An unknown meeting gets HTTP 404 with `{ error: 'Meeting not tracked' }`. A tracked one returns this:

```javascript
res.json({
  id: meeting.id,
  topic: meeting.topic,
  status: meeting.status || 'scheduled',
  participants_in_meeting: meeting.participants.filter(p => p.status === 'in_meeting').length,
  total_participants: meeting.participants.length,
  events_count: meeting.events.length,
  last_event: meeting.events[meeting.events.length - 1]?.type
});
```

The status defaults to `'scheduled'` when none is set. Nadia shows `participants_in_meeting` for the live headcount, because `total_participants` also includes people who left. `events_count` gives the number of logged events, and `last_event` gives the type of the latest one.